At startup, a meal-kit company's order bot reads its model ID from a config file. The bot depends on Claude's `swap_meal` arguments matching their schema, so the developer wants an allowlist that catches a model without that ability.

The ability is strict tool use (`strict: true` on a tool definition), and these newer models support it:

* Fable: claude-fable-5-2, claude-fable-5-1, claude-fable-5
* Mythos: claude-mythos-5-2, claude-mythos-5-1, claude-mythos-5, claude-mythos-preview
* Opus: claude-opus-5-6, claude-opus-5-5, claude-opus-5
* Sonnet: claude-sonnet-5-6, claude-sonnet-5-5, claude-sonnet-5
* Haiku: claude-haiku-5-5

All fourteen IDs can go on the allowlist, and several Claude 4-series models are supported as well. With any of them, the tool `input` follows `input_schema` when the stop reason is `tool_use`. Before configuring a Claude 5.5 or earlier model, the developer should read Anthropic's separate structured outputs guidance for those models.